**Q: Newbie here. Claude writes files containing lots of quote marks through my streamed tool. Could a stray `"` corrupt the arguments without an error?**

Yes. With `"eager_input_streaming": True` the Claude API does not validate the tool input, and an unescaped inner quote can lead the Python SDK's tolerant parser to return a silently truncated or mistyped object. Check the types first. When they're wrong, skip the tool and report the bad input in an error `tool_result`:

```python
import json

for block in tool_uses:  # tool_use blocks from response.content
    args = block.input
    if not (isinstance(args, dict) and isinstance(args.get("path"), str)
            and isinstance(args.get("contents"), str)):
        tool_results.append({"type": "tool_result", "tool_use_id": block.id, "is_error": True,
                             "content": json.dumps({"INVALID_JSON": json.dumps(args)})})
        continue
```

A `path` that passes still needs confining to your project root before any write.